**I'm skeptical that rewording one sentence in a Claude prompt changes anything measurable. Are there numbers?**

There is a worked example with scores. In the Claude Academy course "Claude with Amazon Bedrock", a meal-planning prompt began with the weak question "What should this person eat?" Its opening line was restructured to be clear and direct, becoming "Generate a one-day meal plan for an athlete that meets their dietary restrictions."

The evaluation score jumped from 2.32 to 3.92, and that improvement came from restructuring the opening line alone. Those figures belong to that particular example, but they show that a simple change to the first line can make a significant difference in output quality.